# Annotated Request: Reading a Cached Claude API Prompt from the Top

An inventory assistant sends the same long instructions and the same tool definitions with every Claude API request. Its `system` field looks like this:

```json
"system": [
  {"type": "text", "text": "<large shared prompt>", "cache_control": {"type": "ephemeral"}}
]
```

**The `text` value.** This is the large system prompt that many requests have in common.

**The `cache_control` key.** This marker is called a breakpoint: it marks a position up to which the prompt is cached. For a large shared system prompt it belongs on the last system text block. The example has a single block, so that block carries it.

**What the snippet does not show.** The request also has `tools` and `messages`. The API renders the three parts in a fixed sequence, `tools` first, `system` second and `messages` third, and that sequence has two consequences.

The first is convenient. Tool definitions sit ahead of the system prompt, so everything up to the marker includes them. The one breakpoint above caches tools and system together as a single prefix.

The second is a hazard. Prompt caching is a prefix match, which means that a change at any point invalidates all cached content behind that point. The tool list occupies the front of the prefix. If the assistant sends a different tool in one request, the change lands ahead of both the system prompt and the conversation, so the breakpoint shown above is invalidated, along with any breakpoint in `messages`, even though the system text was never edited.

The code that builds this request therefore has to be designed around the prefix rule from the start, and that includes the code that assembles `tools`.